**Approving a held custom tool call in Managed Agents**

After approving a pending custom tool call in a Claude Managed Agents (beta) session, the client should not expect a second tool use event, because none is emitted. It executes the tool itself and reports the output under the original event's id:

```json
{
  "type": "user.custom_tool_result",
  "custom_tool_use_id": "EVENT_ID",
  "content": [{"type": "text", "text": "Order 1042 shipped."}]
}
```

The approval step comes first: a `user.tool_confirmation` that names the same id. This two-step flow applies when the `agent.custom_tool_use` event has `evaluated_permission` set to `ask`.